# Worked example: reading and updating a user and a workspace in Go

An administrator's program needs to fetch one organization user and one workspace, update both, and then list the workspaces. It uses the beta services `client.Beta.Organization.Users` and `client.Beta.Organization.Workspaces` from the Anthropic Go SDK (`anthropic-sdk-go`). The two services look alike, yet their `Get` signatures differ.

The first step is reading. A user lookup takes just the context and the ID, whereas a workspace lookup also has a params struct as its third argument.

```go
// GET /v1/organizations/users/{user_id}
user, err := client.Beta.Organization.Users.Get(ctx, userID)

// GET /v1/organizations/workspaces/{workspace_id}
var getP anthropic.BetaOrganizationWorkspaceGetParams
ws, err := client.Beta.Organization.Workspaces.Get(ctx, workspaceID, getP)
```

Next come the updates. Each `Update` sends POST to the path that its `Get` read and returns the same type as that `Get`, which is `*anthropic.BetaOrganizationUser` for the user and `*anthropic.BetaWorkspace` for the workspace. The variables can therefore be reassigned.

```go
var userP anthropic.BetaOrganizationUserUpdateParams
user, err = client.Beta.Organization.Users.Update(ctx, userID, userP)

var wsP anthropic.BetaOrganizationWorkspaceUpdateParams
ws, err = client.Beta.Organization.Workspaces.Update(ctx, workspaceID, wsP)
```

The program finishes by listing workspaces with GET /v1/organizations/workspaces.

```go
var listP anthropic.BetaOrganizationWorkspaceListParams
page, err := client.Beta.Organization.Workspaces.List(ctx, listP)
```

Here `page` is a `*pagination.Page[anthropic.BetaWorkspace]`. The generic `pagination.Page` type also comes back from `Users.List` and `Workspaces.Members.List`. If the program later lists a workspace's rate limits or service accounts, it will receive the other pagination type, because `Workspaces.RateLimits.List` and `Workspaces.ServiceAccounts.List` return `*pagination.PageCursor[...]`.